Structured outputs billing on the Claude API is not tied to a successful match. The feature makes Claude's response follow a schema that the developer supplies, but in rare cases Claude isn't able to match it, and the developer might be billed for such a request. On models later than Claude 5.5, such as `claude-opus-5-6`, a stop reason can signal when a response did not match the schema.